Before single sign-on is connected for a Claude for Government tenant, sign-in is limited to Primary Owners and tenant administrators, who use an emailed link. The connection is made by the tenant administrator under **Single sign-on**. An administrator looking for the matching readiness check will find it only on the setup wizard's Finish step, where it is named **Connect single sign-on**.